**Worked example: a novelist prepares for a Claude model's retirement**

Marta brainstorms plot ideas with one particular Claude model and likes its manner. She knows that Anthropic has historically deprecated most models around a year after their initial release, and she has kept that in mind, as Anthropic recommends. When the deprecation of her model is announced, she is ready to act.

**Testing candidates.** She chooses the kinds of prompts that matter most to her: working through a stalled chapter, questioning a character's motive, and generating alternative endings. She runs each one through different newer models and compares the answers side by side. One model comes out as her preferred alternative.

**Describing what she liked.** The chosen model's tone differs from what she is used to, and Marta cannot say exactly how. She points Claude to several conversations that she valued and writes:

> Review these conversations, which are the ones I appreciated most. Based on them, write instructions for yourself that describe how to respond to me.

Claude drafts the instructions. Marta places them in a project for her novel, since projects in Claude can include custom instructions as well as custom context.

**Mixing strategies.** Marta ends up relying on three things: the comparison, the instructions Claude wrote for itself, and the project. A different user might end up with a different set. The strategies for adapting to a model transition do not all apply in every circumstance, but Anthropic expects some combination of them to help in most cases, and it encourages experimenting to find the right one.